Ad spend that fails to convert can sit on any of the platforms a business advertises on. The Windsor.ai for Paid Media plugin for Claude can search all connected ad platforms for such spend and then fix it, and no fix happens until the user has given approval. The command that does this is named `/wasted-spend`.